**Answers for a security reviewer: Claude Enterprise MCP tunnel on a Docker Compose host**

*Which secrets sit on the host?*
The deployment's `data/` directory always holds the TLS key and the connect token. It also holds the CA key under the **Setup token** and **Your own CA** options. Using your own server certificate is the one option that keeps the CA key out.

*How is the directory protected?*
It falls under the organization's own file-permission and encryption-at-rest controls. Docker access on the host is treated as root access.

*Is there a backup, and when is it refreshed?*
Yes. The backup of `data/` is encrypted, and it is renewed after each new CA or token.

*How is a setup token retired?*
Through three steps, repeated once for every setup token. An Owner revokes the token under **Setup tokens** on the tunnel's page in claude.ai, unless that has already happened. The engineer prints the CA fingerprint of each install. The Owner then checks them against **Certificates** on the tunnel's page. A tunnel that never had a setup token skips all three.

*What happens if a listed CA belongs to no one?*
The engineer and an Owner follow the procedure for revoking an unused certificate, which begins by excluding an old CA that an install still serves.

*Does revoking that CA close the finding?*
No. A CA that is still unexplained after that check also triggers the response to a compromised MCP tunnel, whether or not the Owner revoked the CA.